**Is `user.interrupt` a kill switch for workflow runs in Claude Managed Agents?**

It isn't. Sending `user.interrupt` stops the agent while it runs, but it ends none of the workflow runs that are open in the session.

This changes what you see on the event stream. Ordinarily the interrupted turn finishes with a `session.status_idle` event whose `stop_reason.type` is `end_turn`. A workflow run that is running can keep the session in the `running` status, and then that idle event might not arrive. Client code that blocks until `session.status_idle` after every interrupt can be left waiting in a session with runs open, so it shouldn't count on that event there. Managed Agents is in beta on the Claude API under the header `managed-agents-2026-04-01`.